The volunteer webmaster of a book club wants a running log that shows when the monthly Zoom call opens and closes and who comes and goes. Messages are arriving over her live connection, and she needs to know how to tell them apart.

The WebSocket handler in the Zoom plugin's guide "Retrieve Meeting Details and Subscribe to Events" (anthropics/knowledge-work-plugins) switches on each message's `event` field and handles four values. It reads the meeting's title from `payload.object.topic` and the participant's name from `payload.object.participant.user_name`.

```javascript
const { event: eventType, payload } = event;
const meetingId = String(payload?.object?.id);

switch (eventType) {
  case 'meeting.started':
    console.log(`✅ Meeting started: ${payload.object.topic}`);
    break;
  case 'meeting.ended':
    console.log(`🏁 Meeting ended: ${payload.object.topic}`);
    trackedMeetings.delete(meetingId);
    break;
  case 'meeting.participant_joined':
    console.log(`👋 ${payload.object.participant.user_name} joined`);
    break;
  case 'meeting.participant_left':
    console.log(`👋 ${payload.object.participant.user_name} left`);
    break;
}
```

In the full example, the switch runs only for meetings in the `trackedMeetings` Set of followed IDs.